Claude Whiteboards, Claude Sheets and Claude Data are three products that Anthropic introduced together in one announcement. With them, users can brainstorm on whiteboards, build sheets and share data directly in Claude. The announcement is titled "Introducing Claude Whiteboards, Claude Sheets, and Claude Data," and Anthropic lists it among its data and analytics resources.